**What to log from a failed plugin request**

Two pieces of an error body from the Plugins API (Claude Enterprise) are worth keeping. Support asks about a specific call, so save the `request_id` and quote it when you get in touch. Your own code may need to branch where a single status has multiple causes, and for those the standard Claude API error also includes `error.details.error_code`, such as `plugin_name_taken`. If a plugin or version is involved, `error.details.plugin_id` or `error.details.plugin_version_id` identifies it.